The Claude API's Delete Skill endpoint can be called with curl at `api.anthropic.com`:

```bash
curl https://api.anthropic.com/v1/skills/$SKILL_ID \
    -X DELETE \
    -H 'anthropic-version: 2026-10-21' \
    -H "Authorization: Bearer $ANTHROPIC_API_KEY"
```

`$SKILL_ID` holds the identifier of the Skill to remove, and `-X DELETE` sets the HTTP method. The API key in `$ANTHROPIC_API_KEY` travels as a bearer token in the `Authorization` header, alongside the `anthropic-version` header set to `2026-10-21`.